# Which filter to use on the Compliance API remote session list

`GET /v1/compliance/apps/sessions/remote` lists remote sessions, meaning Cowork sessions that run in Anthropic-managed cloud environments. Its filters have different limits, and some exclude each other.

**To look at certain organizations,** pass `organization_ids[]`, with as many as 500 child organization identifiers. Leaving it out enumerates all child organizations that the key may read.

**To look at certain people,** pass between 1 and 10 `user_ids[]` values. The match is on the user who owns the session, so setting this filter removes every agent-owned session from the result.

**To look at certain projects,** pass up to 10 `project_ids[]` values. This filter needs exactly one organization and cannot appear together with `user_ids[]`. It accepts only projects whose `is_coordinated` is true and answers 400 to any other project's ID. It also answers 400 when the projects named hold more than 5,000 sessions in total.

**To look at a creation period,** use the RFC 3339 bounds `created_at.gte` (at or after), `created_at.gt` (after), `created_at.lte` (at or before) and `created_at.lt` (before).

**To follow activity instead of creation,** change the sort key. `order_by` defaults to `created_at`, which puts the newest sessions first. `order_by=updated_at` puts the least recently active first and narrows the other choices sharply: each page needs `updated_at.gte` or `updated_at.gt`, the value on the first page has to fall within the last 30 days, and `organization_ids[]` is the only other filter permitted.

| Need | Parameter | Limit |
|---|---|---|
| Child organizations | `organization_ids[]` | 500 |
| Owning users | `user_ids[]` | 10 |
| Coordinated projects | `project_ids[]` | 10 |

A request sorted by `updated_at` therefore cannot also be scoped to users, projects or a `created_at` range.